**`until_done()`, `RunUntilDoneAsync()`, `RunToCompletion()` and `runUntilDone()`**

These methods, along with `await runner` in TypeScript, do the same job in five of Anthropic's SDKs. Each one is applied to a tool runner, the beta helper that executes your tools and manages the request/response cycle with Claude, and each hands back Claude's final message so your code never has to touch the messages in between.

```python
final_message = runner.until_done()                      # Python
```
```typescript
const finalMessage = await runner;                       // TypeScript
```
```csharp
var finalMessage = await runner.RunUntilDoneAsync();     // C#
```
```go
finalMessage, err := runner.RunToCompletion(ctx)         // Go
```
```php
$finalMessage = $runner->runUntilDone();                 // PHP
```